**Allowed egress hosts**

**Allowed egress hosts** is a field on the **Capabilities** page of the Enterprise Admin Console. It is where the Claude Code sandbox and the hosts that the sandbox allows go when an admin moves managed settings into the console. The sandbox settings in the JSON on the **Claude Code** page can't turn the sandbox on. For that reason, the admin lists hosts in **Allowed egress hosts** and leaves out any `*` entry.